Luis maintains a script that reads the Model Context Protocol (MCP) specification and emits typed classes and reference pages. He wrote it to expect each request's fields nested directly under `params`. Now it finds a bare type name there, although live traffic between clients and servers looks the same as ever.

SEP-1319 explains both observations. This MCP proposal, created on 2025-08-08 with status Final, decouples request payloads from RPC method definitions. The JSON messages on the wire stay the same, yet tools that parse the specification to generate code or documentation are among those primarily affected.

His generator must handle a reference like this one:

```ts
export interface CallToolRequest extends Request {
  method: "tools/call";
  params: CallToolRequestParams;
}
```

Luis updates the script to look up the top-level `CallToolRequestParams` schema, where `name` and optional `arguments` are defined. He tests it against the current MCP specification, because SEP-1319 does not reflect changes made after finalization.